The Claude Customer Support Agent quickstart is configured through a `.env.local` file that the developer creates in the root directory. It holds three variables:

```
ANTHROPIC_API_KEY=your_anthropic_api_key
BAWS_ACCESS_KEY_ID=your_aws_access_key
BAWS_SECRET_ACCESS_KEY=your_aws_secret_key
```

The leading "B" on the two AWS variables is deliberate: the names start with `BAWS_` rather than `AWS_`. The README notes that the letter is added for a reason it takes up later, in its deployment instructions.